`CLAUDE_CODE_DISABLE_ARTIFACT` is the environment variable that turns off the Artifact tool in Claude Code. In a deployment with a self-hosted Agent Proxy, set it to `1` on the runner:

```
CLAUDE_CODE_DISABLE_ARTIFACT=1
```

The variable is needed because blocking the Artifact host, `*.frame.claudeusercontent.com`, at the proxy doesn't turn off the tool, whether the block comes from a Claude Tag bundle or from a request hook.